**Reading a past session's branch, folder, tag, first prompt and creation time**

The branch a session ended on, the directory it worked in and the time it was created are all part of the metadata that `listSessions()` returns in the TypeScript Agent SDK, though any of them may be `undefined`. In `SDKSessionInfo` they are `gitBranch`, `cwd` and `createdAt`, the last in milliseconds since epoch from the first entry's timestamp. The same holds for the first meaningful user prompt, `firstPrompt`, and for the user-set label, `tag`, which `tagSession()` sets.

```typescript
import { listSessions } from "@anthropic-ai/claude-agent-sdk";

const [latest] = await listSessions({ limit: 1 });
if (latest?.createdAt !== undefined) {
  console.log(latest.createdAt, latest.cwd, latest.firstPrompt);
}
```